# Code review: Claude Code variables in the wrong places

A pull request adds this to a project's `settings.json` for a team on Linux:

```json
{
  "env": {
    "CLAUDE_CODE_PROCESS_WRAPPER": "/opt/corp/launcher",
    "CLAUDE_CODE_PROJECT_DIR_NAME": "work",
    "CLAUDE_CODE_REMOTE": "true"
  }
}
```

**`CLAUDE_CODE_PROCESS_WRAPPER`: move it.** The value is a valid argv prefix, and it would send the processes Claude Code starts from its own binary (the background service hosting agent view sessions, for example) through the corporate launcher. Project and local settings can't set it, though. It belongs in the `env` block of user or managed settings. A shell export is the wrong fix, since the detached background service must inherit the value. It needs v2.1.208 or later and is ignored on Windows.

**`CLAUDE_CODE_PROJECT_DIR_NAME`: take it out of settings altogether.** This variable replaces the `projects/` directory name that Claude Code would otherwise derive from the working directory path. No settings file `env` block can supply it, because Claude Code reads it only from the environment that starts `claude`. It is also ignored while `CLAUDE_CONFIG_DIR` is unset, and it requires v2.1.234 or later. Launch like this:

```bash
CLAUDE_CONFIG_DIR=/srv/tenant-a CLAUDE_CODE_PROJECT_DIR_NAME=work claude
```

That session's transcripts and auto memory are then stored under `/srv/tenant-a/projects/work/`.

**`CLAUDE_CODE_REMOTE`: delete it.** This variable is there to be read. It is set to `true` automatically when Claude Code runs as a cloud session, and a setup script or hook checks it to detect that case:

```bash
if [ "$CLAUDE_CODE_REMOTE" = "true" ]; then
  echo "cloud session"
fi
```